Lucia, a junior developer at a travel agency, has just copied the starter folder in the `anthropics/agent-sdk-workshop` repository. She has three things in hand: instructions telling the agent to act as a trip planner, a choice of tools it should use, and a JSON list of tour packages. Her question is where each one goes.

A breakout, the workshop's name for an agent folder under `02-breakouts/`, splits these between two places. The Python file `config.py` is where you pick the agent's tools and write its prompt. The `data/` folder holds the breakout's JSON data. For a breakout named `my-agent`, the paths are:

```
02-breakouts/my-agent/config.py
02-breakouts/my-agent/data/
```

Lucia's trip-planner instructions and tool selection therefore go in `config.py`, and her tour packages go in `data/`. She tries it out with `./workshop breakout my-agent`.